Stefan, a data analyst at an agricultural cooperative, wants Claude to pull a public crop-price page and then run calculations on the numbers. A teammate's example uses newer tool versions than his Python environment, installed in early June 2026, recognizes.

His Anthropic Python SDK predates both additions. Support for the code execution tool version `code_execution_20260120` was added in SDK version 0.110.0, released on 2026-06-18. Support for the 20260318 version of the web fetch tool was added in SDK version 0.113.0, released on 2026-06-29.

Since Stefan needs to fetch a page and run code, he upgrades to 0.113.0 or later, which comes after both releases. For `code_execution_20260120` alone, 0.110.0 would be enough. The dates inside the tool versions are part of their names and are earlier than the SDK releases that added support.